# Design note: what ordinary channel members can do in Claude Tag

Claude Tag, the Claude app in Slack, leaves work that happens inside a channel open to that channel's members. Without any special role, a member can write channel memory and can create, list, or disable scheduled jobs in the channel. A member can also remove Claude with `/remove`, unless the Slack admin restricts the command.

Scheduled jobs don't widen anyone's access. They run with the channel's credentials, so whatever the channel can't reach is also out of reach for the member who created the job.

Some member actions depend on **Channel member edits**, a setting on the channel's scope:

| Action | Setting isn't **Block** | Setting is **Block** |
| :- | :- | :- |
| Change **How Claude participates** | Members can | Members can't |
| Set channel instructions from the Configure link | Members can | Members can't |
| Set the default model by asking Claude in a thread | Owners, channel managers, and members can | Not available |

Someone with the built-in **Admin** role in the Claude organization falls in the member category. That role lacks the **Claude Tag Admin** permission, so its holder can take the member actions in channels they belong to.

Who may invoke Claude at all is a separate, workspace-wide decision. An Owner sets it with one toggle, labeled **Restrict to roles with Claude Tag access** on Enterprise and **Restrict to your organization** on Team. No per-channel responder allowlist exists, so the toggle can't be narrowed to a list of people for a single channel.